**Symbolic links in uploads to Claude Desktop on 3P**

Symbolic links are left out of the plugins and skills that users upload in Claude Desktop 20.10192.0 or later on third-party (3P). An upload therefore has to contain the files themselves. A skill or plugin that relies on a symbolic link to reach one of its files needs that link replaced with the actual file before the user uploads it.